**Troubleshooting: listing Claude models with `GET /v1/models`**

*The request returns HTTP 400.* Read the response body as well as the status. List Models has two error codes of its own, `claude_code_key_creator_not_member` and `organization_on_hold`, and both use status 400, so the status cannot tell them apart. The code is the value of `error.details.error_code` in the body. A failure may also be one of the general HTTP errors that any Claude API method can return.

*A script written for `api.anthropic.com` now has to run on Claude Platform on AWS.* The AWS request uses a different host and SigV4 signing (AWS Signature Version 4) in place of a bearer API key. Compare the script with this form:

```bash
curl https://aws-external-anthropic.$AWS_REGION.api.aws/v1/models \
    -H 'anthropic-version: 2026-10-21' \
    --aws-sigv4 "aws:amz:$AWS_REGION:aws-external-anthropic" \
    --user "$AWS_ACCESS_KEY_ID:$AWS_SECRET_ACCESS_KEY" \
    -H "x-amz-security-token: $AWS_SESSION_TOKEN" \
    -H "anthropic-workspace-id: $ANTHROPIC_AWS_WORKSPACE_ID"
```

`$AWS_REGION` appears twice, once in the host name and once in the signing string. The access key and secret go in `--user`, while the session token and the workspace ID each have a header.

*A model's `retires_at` date has passed, yet its `lifecycle` still says `deprecated`.* The response is consistent. `retires_at` is the scheduled retirement date, and a past value on a deprecated model means that the retirement is late and has not yet occurred. Only `lifecycle` signals retirement, by taking the value `retired`. Retired models are also left out of the default list and appear only when the `lifecycle[]` query parameter requests `retired` explicitly.